**Q: Once a company adopts Dust, do people keep using it? Any numbers on that?**

Anthropic's case study on Dust, the platform where teams build and manage AI agents, reports an average of 70% weekly active usage across customer organizations. The figure is an average over those organizations, so it does not describe any one customer. The case study credits use cases like deep research and workflow orchestration with helping Dust spread across teams and driving that level of usage. It notes that the same pattern is visible inside Dust's own team, where engineers use their day-to-day work as a testing ground for what the platform can bring to customers.